**Q: Is `low` effort on Claude Opus 4.7 basically the same deal as `low` on Claude Opus 4.6? I'm planning what to route there.**

Expect a stricter model. Claude Opus 4.7 respects effort levels (the `output_config.effort` value in the Messages API that governs token spending) more strictly than Claude Opus 4.6 does, and the difference is greatest at `low` and `medium`. At lower levels, Opus 4.7 scopes its work to what you asked for and doesn't go beyond it. Route short, scoped tasks to `low`, where it is efficient. When a task has multiple sections and still runs at `low`, include an explicit checklist of those sections in the prompt.